**Skip mode in Claude Cowork: does it override every connector permission?**

No. In "Skip all approvals," Claude doesn't pause to ask and nothing checks its actions automatically, so connector tools set to "Always allow" or "Needs approval" are approved. Two settings still hold. "Blocked" tools are denied, and Claude is built to ask before each use of an "Always ask" tool, even in Skip. A scheduled task may finish without that tool. Because there's no automated review, choose Skip only when you completely trust every action, connector, file, and app involved in the task.